`AnthropicGoogleCloud()` is called with no project or workspace argument in Python. This client for Claude Models on Google Cloud (Anthropic managed) reads the project and workspace ID from environment variables:

```python
from anthropic import AnthropicGoogleCloud

client = AnthropicGoogleCloud()
```

The client it replaces, `AnthropicVertex` for Claude Models on Google Cloud (Google managed), is given its project and region directly, here with the global endpoint:

```python
from anthropic import AnthropicVertex

project_id = "MY_PROJECT_ID"
region = "global"

client = AnthropicVertex(project_id=project_id, region=region)
```